**How to apply GPLv3 to a new program**

These steps follow the appendix "How to Apply These Terms to Your New Programs" in the GNU General Public License v3.0 (GPLv3), whose text is reproduced in THIRD_PARTY_NOTICES.md in the anthropics/skills repository.

1. Attach the notices to the program. The appendix calls the start of each source file the safest place, because it states the exclusion of warranty most effectively. Every file should carry at least the "copyright" line and a pointer to the full notice.

2. Fill in the template, which opens with these lines:

```
<one line to give the program's name and a brief idea of what it does.>
Copyright (C) <year>  <name of author>
```

It continues by saying that the program is free software, which can be redistributed and modified under "either version 3 of the License, or (at your option) any later version". A no-warranty statement follows, and then a pointer to https://www.gnu.org/licenses/.

3. Add information on how to contact you by electronic and paper mail.

4. If the program does terminal interaction, have it print a short notice like this when it starts in an interactive mode:

```
<program> Copyright (C) <year> <name of author>
This program comes with ABSOLUTELY NO WARRANTY; for details type 'show w'. This is free software, and you are welcome to redistribute it under certain conditions; type 'show c' for details.
```

The commands 'show w' and 'show c' are hypothetical and should display the appropriate parts of the license. Your program's commands might be different, and a GUI interface would use an "about box".

5. If necessary, get your employer (if you work as a programmer) or your school, if any, to sign a "copyright disclaimer" for the program.